Updating one sourcing event should not disturb anything else stored on the Open work page. In the Claude for Manufacturing plugin, the supplier-quote-request skill handles this by giving each event a single `###` heading inside the `## Sourcing events` block and replacing that entry where it stands, so the remaining blocks and files are left untouched. The replacement names the block and the event's ID, in the form `put --block "Sourcing events" --entry <event id>`.